**The shared schema of `sources.model` and `sources.reply_mode`**

`sources.model` and `sources.reply_mode` have exactly the same nested schema in the Anthropic Terraform provider's `anthropic_beta_claude_tag_slack_channel` data source, which describes a Slack channel set up for Claude Tag. That schema also appears under `sources.guest_policy` and `sources.instructions`. In this data source, `sources` records, for each setting, the settings level that its value in `settings` comes from, and these four members list the same six levels with the same fields inside them.

```
sources.model.slack_workspace.slack_workspace_id
sources.reply_mode.slack_workspace.slack_workspace_id
sources.guest_policy.slack_workspace.slack_workspace_id
sources.instructions.slack_workspace.slack_workspace_id
```